Suppose a multiagent session in Claude Managed Agents (beta) contains several threads, each the event stream of one subagent, and a developer wants to archive a particular one. The request is `POST /v1/sessions/{session_id}/threads/{thread_id}/archive`, which is distinct from the session endpoint `POST /v1/sessions/{session_id}/archive`. The thread-level operation goes by ArchiveThread, and Python or TypeScript code reaches it through `client.beta.sessions.threads.archive`. Direct HTTP callers send `anthropic-beta: managed-agents-2026-04-01` with the request.